**Briefing: the Transcription & Subtitles plugin**

Transcription & Subtitles is a plugin listed in the Claude marketplace, at claude.com/marketplace/plugins/transcription-subtitles. According to its listing, it works on recordings kept in the user's MegaScenes library and converts what is spoken in them into written form.

*What it takes in.* The starting point is one file from the MegaScenes library that contains speech. That file can be an audio recording or a video.

*What it produces.* The listing names two written results. One is text, meaning the spoken words written out. The other is a set of subtitles in the SRT format, in which timestamps tie the words to the moments when they are spoken.

*What it can add for video.* Beyond the text and the SRT subtitles, the plugin can make a subtitled version of a video. The subtitles are drawn into the picture, and the result is saved as a copy of the video.

*Where the copy goes.* The subtitled copy is saved back to the MegaScenes library. The library therefore plays two parts in the plugin's work: it supplies the audio or video file to be transcribed, and it receives the new video with its subtitles drawn in.